A legal-research startup runs two Claude pipelines: short case blurbs and very long briefs. Someone proposes one recovery routine for both, built around picking up a token at the end of the stream.

That routine belongs to Resumable Messages, a beta feature of the Claude Messages API, and its steps apply only if the request enables the feature. Here, only the briefs do. For those requests, two cases have their own handling:

- **The stream reaches `max_tokens` or the server timeout.** It ends with a stop reason, and it can be resumed if `message_delta` has a resumption token. The server timeout can end in a `timeout_error` instead.
- **The stream fails on a request that sent a resumption token.** Send that request again with the same token.

The blurbs use ordinary capture-and-resume: save the partial text and send a continuation request. Streams with structured outputs or strict tools are discarded and re-sent.